**Teaching a summarizer to paraphrase**

*Since upgrading from Claude Fable 5 to Claude Fable 5.1, our meeting-prep briefs repeat article text with no quote marks. Do I need a big library of sample outputs?*

One complete example in the system prompt is the recommended fix. When summarizing documents, Claude Fable 5.1 is more likely than Claude Fable 5 to reproduce passages without marking them as quotations. The example needs three parts: the user's request, a correct response, and an explanation of why that response is correct.

```text
<example>
<user>...the request...</user>
<response>...a correct response...</response>
<rationale>CORRECT: ...why the response is correct...</rationale>
</example>
```

In Anthropic's sample, the rationale points out that one short phrase is marked as a quotation and every other claim is reworded.